The NEEDS CHANGES template of the `stakeholder-summary` skill, in the commercial-legal plugin of Anthropic's claude-for-legal repository, is used when a contract review found problems. It offers two alternatives for the stakeholder's checklist. Either there is nothing to do until the contract returns from the counterparty, or the stakeholder has a business decision to make.

```markdown
**What you need to do:**
- [ ] Nothing yet — I'll let you know when it's back from them.
  OR
- [ ] [Business decision they need to make: "If they won't budge on X, are you
  okay with Y, or do we walk?"]
```